Hana, a real estate agent, has a list cluttered with test runs and abandoned jobs she gave Claude while learning how it handles longer work. She wants them gone and wonders how quickly removal takes effect.

In Claude Cowork, available on paid Claude plans for multi-step tasks, she controls her tasks and can delete one at any time. For a single task, she clicks "⋮" next to it and chooses "Delete." To clear a batch, she selects tasks from her Tasks list and clicks the trash icon.

Deletion happens in two stages. The task leaves her task history immediately, and it is deleted from Anthropic's backend storage systems within 30 days, in line with Anthropic's data retention periods.